`updateModelContext` is the call that the widget-templates reference of the `build-mcp-app` skill (mcp-server-dev plugin, anthropics/claude-plugins-official) recommends for silent state in a carousel widget. Changes to a cart or a selection should go through it, so Claude is informed without the chat being spammed. `sendMessage`, which posts a user message into the conversation, is kept for terminal actions such as "checkout" or "done". Its shape, taken from the confirm template, is:

```js
app.sendMessage({ role: "user", content: [{ type: "text", text: "Confirmed." }] });
```